**Q: I've worked with purchasing data for years, and catalog lead times rarely fit every destination. Does StockPilot's supplier logic account for which warehouse is receiving?**

It does. The `supplier-selection` skill in Anthropic's StockPilot workshop has guidance for each of the workshop's simulated warehouses:

- **WH-WEST (Reno):** most suppliers ship from east-coast distribution centers, so Claude adds +2 days to the catalog lead time. This is a rule of thumb that holds unless a supplier note says otherwise.
- **WH-EAST (Carlisle):** its two-shift receiving dock makes it the best destination for an expedited purchase order that needs same-day inbound scheduling.
- **WH-CENTRAL (Kansas City):** this overflow and transfer hub is almost always the origin when sourcing an inter-warehouse transfer rather than a purchase order.